An IT specialist supporting a university biology building has finished installing a research assistant for one lab. He wants to know whether anything else must be downloaded before he closes the ticket.

In the bio-research plugin, from Anthropic's anthropics/knowledge-work-plugins repository, the fourth step of the `start` skill tells Claude to mention two additional MCP servers. MCP servers are the plugin's data sources and tools, and these two are available as separate installations. One is a genomics platform, shown by the placeholder `~~genomics platform`, and the other is a tool database, shown as `~~tool database`. The skill states the conditions plainly: "These require downloading binary files and are optional." The specialist can close the ticket without them, or download the binary files if the lab asks for either server.